**Several browsers connected to Claude in Chrome. Can I choose which one Claude Code uses?**

You can, as of Claude Code 2.1.154, and there are two ways to do it. The first is to run the `/chrome` command and choose "Select browser…", where you pick among the browsers that are connected. The second happens in the chat itself: when a browser action runs while multiple browsers are connected, you can pick the one to use at that moment. Both routes came with the Claude in Chrome update in that release.